**Marketplace names that look like paths or phrases**

A maintainer who calls a Claude Code plugin marketplace `team plugins`, `team/plugins`, `..` or `.` has chosen a name that fails validation, and so has one who leaves the name blank. Spaces, forward slashes, backslashes, double-dot sequences and a lone dot are all disallowed. A kebab-case value in `marketplace.json` avoids every one of these problems:

```json
{ "name": "my-marketplace" }
```

The check comes from `claude plugin validate`, which sorts its marketplace findings into Errors and Warnings. All of these naming mistakes belong to the Error level.